A plugin installed at project scope from the deprecated `claude-community` marketplace can be switched off for just one person in Claude Code. After getting a replacement copy of the plugin, open a shell in the project and pass `--scope local`:

```bash
claude plugin disable <plugin>@claude-community --scope local
```

Disabling the community copy is what lets your next Claude Code session load the replacement, for example the copy synced from claude.ai. For a plugin that isn't installed at project scope, the step is plain `claude plugin disable <plugin>@claude-community`.